# Troubleshooting: Claude Code exits at startup or MCP servers go missing under `managed-mcp.json`

`managed-mcp.json` is an administrator-deployed file that takes exclusive control of Claude Code's MCP servers. The first three entries apply when Claude Code can read and parse the file.

**Claude Code quits on a workstation with `You cannot dynamically configure MCP servers when an enterprise MCP config is present`.**
The launch command passed servers through `--mcp-config`. A workstation with the managed file deployed refuses that flag and exits. Launch without it.

**Claude Code quits when `--strict-mcp-config` is passed.**
That flag asks to replace the managed set, which the file forbids. The exit happens on workstations and in cloud sessions alike.

**A cloud session starts, but connectors are absent and no message explains why.**
The host running the session, such as a self-hosted runner, has the file deployed. Claude Code skips the claude.ai connectors and other servers that the cloud host supplies through `--mcp-config`, with a few exceptions. The session itself shows the user nothing about this. The skipped servers are named in a warning on Claude Code's stderr, and a self-hosted runner records that warning at the `debug` log level.

**A user's own servers still show up in `claude mcp list`.**
The correct output contains only the file's servers plus any provided through the `managedMcpServers` setting. Personal servers in the list mean Claude Code isn't reading the file. Verify the path and the permissions on its parent directories. The paths are `/Library/Application Support/ClaudeCode/managed-mcp.json` on macOS, `/etc/claude-code/managed-mcp.json` on Linux and WSL, and `C:\Program Files\ClaudeCode\managed-mcp.json` on Windows.

**The file's servers are missing from `claude mcp list`.**
Look at the `MCP config diagnostics` section. If it reports errors for the enterprise config, correct them and ask the user to restart Claude Code.